A project's history outlives the project in the Claude Compliance API. After a request fails with a 404 such as `No project is found with the provided id.`, you can still look for the events that mark the project's creation and deletion and reconcile the ID against them. Deletion by your organization's retention policy is the exception, since it leaves no deletion event behind. The events to check are recent `claude_project_created` and `claude_project_deleted` activities in the Activity Feed.